Entries in anthropics/claude-code-playground, the Anthropic DevRel team's repository of Claude Code setups, skills and demos, must be self-contained. Each entry carries three things inside its own folder: its dependencies, its instructions and its licensing notes. An entry also leaves the repository root alone, adding no dependencies, package manifests or tooling at that level. CONTRIBUTING.md opens this rule with the words "Keep entries self-contained".